A home baker has just added a plugin to Claude so that she can read a sourdough tutorial from YouTube as text instead of pausing the video with floury hands. Now she is unsure what to type to set it going.

The plugin is YouTube Transcriber, and the skill inside it is called `youtube-transcriber`. The skill's description includes trigger phrases, meaning wordings that bring the skill into use. One phrase listed after "Trigger on:" is this:

```
transcribe this video
```

She can use those exact words when asking Claude for the text of her tutorial, because the skill names them among its triggers. The `youtube-transcriber` skill works by extracting auto-generated captions directly from the browser, and it handles playlists as well as single videos. According to its description, it needs no API key and no external service.